**Are member lookups logged?**

*I thought the Claude Compliance API activity feed only captured changes to membership, like invites and removals. Does just looking at members leave a record?*

Reads are recorded as well. Two activity types in `GET /v1/compliance/activities` cover them. `org_user_viewed` means that an organization user was viewed, and its `user_id` field is the tagged ID of the person viewed. `org_users_listed` means that the organization's users were listed; it has no `user_id` field, only `type`, `actor`, `id`, `created_at`, `organization_id` and `organization_uuid`. To pull just these reads, pass both type names in the `activity_types[]` query parameter.